Questions pile up in a university's reporting channel because staff post them to the room and never think to mention the assistant. The reporting lead wants those answered too.

Claude Tag, which was in public beta as of August 13, 2026, can be allowed to be more proactive in any Slack channel she chooses. In such a channel Claude reads along and steps in to help when needed, without waiting for someone to tag @Claude.

Anthropic's data team reported its own result in an article of that date. In one of its data channels over the previous month, Claude Tag answered more than 75% of the questions people posted, typically within a minute or two, even without being called. That figure covers one channel at Anthropic for one month, in a deployment backed by the governed definitions Anthropic's analysts use.